**Q: Our design uses a self-hosted sandbox plus a memory store for Claude Managed Agents. Does it carry over unchanged if we run on Claude Platform on AWS?**

No, two things differ for `self_hosted` environments there, where your own worker executes the agent's tools.

The first affects your design directly: on Claude Platform on AWS, those sessions can't attach memory stores. The part of your plan that depends on an attached memory store needs rethinking before you move.

The second is authentication. On Claude Platform on AWS the worker authenticates with IAM instead of an environment key, so any setup step that hands the worker an environment key gets replaced by IAM authentication.